**No multi-factor marker in the sign-in token**

Rafael, who develops a payroll connector, wrote a rule that blocks any automatic sign-in lacking a record of multi-factor authentication. Users who did complete a second factor are being blocked.

His rule misreads Enterprise Managed Auth, available on Claude Team and Enterprise plans, in which Claude presents a signed JWT called an identity assertion. In Claude-issued assertions, `auth_time`, `amr` and `acr` are all optional. Claude passes `amr` and `acr` along unchanged from the identity provider, and a missing `amr` doesn't mean the user skipped multi-factor authentication. Rafael stops treating its absence as evidence.

He also corrects how he reads `auth_time`. It is the moment the identity provider authenticated the user, or otherwise the moment the user signed in to Claude. His code must cope when the claim isn't there.